Architects upload floor plans to a renovation app, which asks Claude Opus 4.5 where the doors and windows are and then draws markers at the positions it gets back. The drawing code and the price charged per plan were both tuned on that model. The team wants to run the feature on Claude Opus 5.6 through the Messages API.

Two things need a second look because these requests send images: costs and coordinates. Rechecking both is a migration step for code that comes from Claude Opus 4.6, Opus 4.5 or Opus 4.1. Send a sample of real floor plans to `claude-opus-5-6` in a development environment, confirm that the markers still land on the doors and windows, and measure what each plan now costs. Text-only requests can skip this step, though from these three models the same text can also take more tokens.